Claude's current tokenizer arrived with Claude Opus 4.7, and it changed how much text 1M tokens represents. On this tokenizer, 1M tokens is roughly 555k words or 2.5M Unicode characters. Models that came before it fit about 750k words into the same 1M tokens. Both word counts are approximations, and the newer one is the smaller, so an estimate made for an earlier model overstates what fits on the current tokenizer.